A per-task rollup of `usage` objects turns an application's own Claude API logs into a baseline cost per task without any new spend. The rollup groups the logged objects by completed task, not by individual request, and prices four token counts separately: regular input, cache writes, cache reads and output. Each count has its own rate, and those rates are taken from Anthropic's pricing page instead of from memory.